It is release night, and Amara's coding agent on Claude Fable 5.2 fails whenever it inserts a note into an earlier turn. A proper rewrite will take days, and she needs requests to succeed now.

The Messages API error comes from preserved thinking, which applies to all API accounts on Claude Fable 5.2. It rejects a thinking block, the encrypted record of Claude's reasoning, when the context before it has been modified.

Amara can opt in to have the affected thinking blocks dropped, using the header and setting described in Anthropic's preserved thinking documentation. The request then goes through, and Claude Fable 5.2 responds without seeing those blocks. The API response tells her which blocks were dropped.

Dropping blocks can significantly increase output tokens, so this is a temporary measure while she updates the agent.